# Decision Guide: Does Your Claude API App Benefit From Speculative Prompt Caching?

Speculative prompt caching is a Claude Cookbook pattern in which an application warms the prompt cache before the user's question is sent. Four questions help decide whether it suits an application built on the Claude API.

**How big is the context?** The pattern pays off most when the context is large, meaning more than 1000 tokens. The Cookbook's own example is far above that line: the SQLite b-tree implementation, roughly 150k tokens of C code that a user wants to ask about.

**Is the context reused?** The strongest fit is material that several queries draw on, such as one code base that the user questions repeatedly.

**Is the first answer slow to start?** Under ordinary prompt caching, nothing happens until the user submits. The first request that carries the large context then has to write it into the cache and produce the response, which stretches time-to-first-token, the wait before any output appears. If that wait is your complaint, speculative caching addresses it directly by shifting cache creation into the period when the user is still typing.

**Can you start before the question exists?** Warming should begin as early as possible. An interface that already has the context in hand and can react when a user focuses an input field has a natural place to trigger it.

| Situation | Fit |
|---|---|
| Over 1000 tokens, reused across queries, known while the user types | Most effective case |
| Small context, or one that is not reused | Outside the conditions where the pattern works best |